**Timeline: Rowan, Rocket Money's finance agent, from build to planned expansion**

Rowan is a financial agent from the personal finance app Rocket Money. Users text it a question in plain language and it does the work, using Claude models: Haiku 4.5 for routing, Sonnet 5 for most subagents and Opus 5 for financial tasks that need deeper reasoning. The sequence below follows Anthropic's case study of the company.

**December 2025 to July 2026.** As the team built Rowan, its monthly code commits rose from 11 to 128.

**The beta.** Rocket Money reported near-zero hallucinations, meaning content the model invented. Chase Adams, VP of AI Engineering, said: "We haven't had any meaningful hallucination patterns with our beta users so far." Suspected cases, he added, usually proved to be a problem in the data and not a fabrication by the model.

**At the time of the case study.** Rowan was entering a private rollout in phases, with its first paying users at the front.

**The second half of the year.** Rocket Money planned to keep expanding the rollout through this period.

**The longer term.** Aaron Dignan, VP of Product & AI, said Rowan "will continue to think about one thing: money," because in his view a high-quality experience comes from specialization. That plan rests on a company hypothesis about how people will eventually use AI. Rocket Money expects them to hire a handful of specialized agents, covering the major roles in their life, instead of relying on one agent for everything.